**Zoom plugin gotchas: creates, deletes and daily quota**

The rate-limiting guide of the partner-built Zoom plugin in Anthropic's knowledge-work-plugins repository includes three gotchas tied to specific Zoom API limits. Meeting creation that fails at 100 per day has hit the per-user limit, and the fix is to distribute creation across hosts. Concurrent DELETE errors go away when DELETE operations on the same user are serialized, meaning run one at a time. A daily limit reached unexpectedly comes from Heavy and Resource-Intensive requests, two of Zoom's rate-limit categories, sharing one quota.